At a translation agency, setup is finished: a glossary-checking agent exists, and so does the cloud environment it will work in. A project manager now clicks "Check glossary", and the Ruby backend has to start an actual run. In Claude Managed Agents that run is a session, created with `client.beta.sessions.create`:

```ruby
session = client.beta.sessions.create(
  agent: {type: "agent", id: agent.id, version: agent.version},
  environment_id: environment.id,
  async_tools: {type: "enabled"},
  title: "Quickstart session"
)
puts "Session ID: #{session.id}"
```

The `agent` and `environment` objects come from earlier calls to `client.beta.agents.create` and `client.beta.environments.create`, and the session refers to both by ID. The typed hash also names the agent's version. The agent must already exist, so the click handler uses the stored ID and does not create a new agent. The agency can replace the `title:` text with a project name.